**MoSPI MCP server: how many tools, and what are they called?**

There are four, and each name begins with a step number. The MoSPI listing in the Claude marketplace gives them in this order:

```
step1_know_about_mospi_api
step2_get_indicators
step3_get_metadata
step4_get_data
```

The numbering runs from `step1_know_about_mospi_api` through indicators and metadata to `step4_get_data`. These tools belong to MoSPI's MCP server, which connects AI assistants to India's official government statistics so that they can be accessed through natural language. MoSPI is the Ministry of Statistics and Programme Implementation, Government of India, and the listing states that all the data comes directly from that ministry via the eSankhyiki portal.